Seeing every tool that a Python MCP (Model Context Protocol) server provides once took an extra click on a "List Tools" button, in version 1 of the browser-based inspector. With the version that the Python MCP SDK's `mcp dev` command launches now, that click is gone and the button is absent. The server's tools are listed in the Tools tab of MCP Inspector version 2.